Column by column, a data-migration agent maps a legacy database onto a new schema. After a few hundred tool calls, each step begins with a noticeable pause before Claude's first word appears.

Part of the work grows with the history: every turn uploads the whole conversation again, and the API validates and tokenizes all of it again. Message threads, in beta on the Messages API, target exactly this, and they help most in long agent loops. The server keeps the conversation for a short time, so requests shrink and most of that processing covers only the new turn. Time to first token stays lower and steadier as the run lengthens.

To use them, send the `message-threads-2026-08-12` beta header, add `"thread": {"type": "create"}` to the first request, and afterward send only new messages with `"thread": {"type": "continue", "previous_message_id": "<previous id>"}`.